Holding back an SDK upgrade is the right move for Agent Skills code that still depends on beta-shaped types, where a Skill has `display_title`, `latest_version`, and a string `source`. Newer Claude SDK releases stop sending `skills-2025-10-02` from `client.beta.skills` and return the non-beta shapes instead. A C# project in this position stays below 12.44.0, and a PHP project below 0.45.0, until its migration is done. The other cutoffs are Python 1.2.0, TypeScript 0.122.0, Go 1.68.0, Java 2.59.0, and Ruby 1.67.0.